**Forty support tickets, one agent: how many sandboxes is that?**

*We want a Claude Managed Agents agent to work on each incoming ticket separately. If forty come in, what does Anthropic spin up?*

If you run the agent once per ticket, you get forty sessions and forty containers. A session is one run of the agent, and Anthropic provisions a separate sandboxed container for each session. The agent's tools execute inside that container. You don't need forty agent definitions, because the agent config is reusable.

One setup behaves differently. When the environment (the config that describes the sandbox) is of type `self_hosted`, the tools execute on your own worker instead of in a container that Anthropic provisions.